When some users never get provisioned during a Claude Cowork rollout on Claude Enterprise and nothing reports an error, one cause to check is a shortage of seats. User provisioning through SCIM fails without any message once it tries to exceed the number of seats the organization holds. Consumption-based billing does not remove this ceiling. To avoid the problem, an admin compares the list of people to be provisioned with the organization's seat allocation while planning billing, before touching any admin console.